"Double-check your findings" sits at the bottom of every prompt that Hannah, a newsroom developer, sends to her checking agent. On long jobs the second look sometimes never happens, because an instruction like that gets skipped under context pressure.

Claude Code dynamic workflows make the second look structural. Claude writes a JavaScript orchestration script for the task and passes it to the `Workflow` tool, whose runtime executes it in the background. The plan is enforced by code: a skeptic pass, in which an agent tries to refute an earlier verdict, runs after the verifier agents because the script's control flow sequences it that way. Nothing depends on Claude remembering an instruction. Hannah describes the stages in her prompt, with verifiers first and then one skeptic for each confirmed verdict. The extra verification uses more tokens than a run that skips it.